**Repeated blocks in Claude Code auto mode**

Auto mode is the Claude Code permission mode in which a classifier model reviews actions so that you aren't prompted for them. It has a fallback for repeated blocks: if the classifier blocks an action 3 times in a row, or 20 times in total, auto mode pauses and Claude Code goes back to prompting you. The pause lasts until you approve the prompted action, which resumes auto mode. A non-interactive `-p` run with no permission host behaves differently, and Claude keeps working past either threshold.